**Decision guide: Windows session or WSL session in Claude Code Desktop?**

On Windows, the Code tab of Claude Code Desktop can run a session on Windows itself or inside a WSL 2 Linux distribution. Work through these questions to choose.

**Where is the repository stored?** If it lives in the WSL distribution's filesystem, use a WSL session. Windows reaches those files over a network filesystem, which makes work slow and breaks file watching. Running the session inside the distribution removes both issues.

**Are you about to open a folder whose path begins with `\\wsl.localhost\`?** You can select a `\\wsl.localhost\...` folder in the normal folder picker, and Desktop reopens it inside the distribution it belongs to. Picking such a folder is therefore another way into a WSL session.

**Does your workflow depend on plugins?** Plugins are not available in WSL sessions. If a task needs one, weigh that loss against the speed and file watching benefits before you commit to WSL.

**Is the computer managed by your organization?** WSL sessions may be unavailable on managed devices. When a session fails to start and the message says the device is managed, your administrator controls that restriction.

| Situation | What it means |
|---|---|
| Repository inside the distribution | Choose a WSL session |
| `\\wsl.localhost\...` folder picked | It reopens in that distribution |
| Plugins required | Not available in a WSL session |
| "Device is managed" failure at start | The administrator controls it |